The bug triage bot for a mobile game studio keeps labeling crash reports the old way. Its developer rewrote the agent's system prompt yesterday through `agents.update()` on Claude Managed Agents (beta), the call went through, and yet brand-new sessions started by the studio's backend still follow the earlier rules.

The place to look is the backend code that creates sessions. In Managed Agents, an update that changes an agent produces a new version under the same ID, and only new sessions that don't pin a version use it. Pinning means naming one specific version of the agent in application code. If the backend pins one, its sessions keep running that older version after the update. The fix is to change the pinned version in the code to the new one, and to repeat that edit after each later update that should take effect.